**The "Ask [Your Company Name]" project in Claude**

"Ask [Your Company Name]" is a project that appears in the Claude sidebar, with the organization's name in place of the brackets. It is a separate project that an admin sets up and connects to company-wide sources. When a user works in it, Claude searches across the tools connected to the project in one place, including team documents in SharePoint, company-wide Slack channels, other people's shared files, and company knowledge bases.